**Screenshots pass through my resize step, but `zoom` output goes back untouched. Do size limits apply there too?**

They do. For the browser use tool (`browser_toolset_20260801`), the Claude API doesn't downscale toolset images. It rejects a screenshot or a zoom image that exceeds your model's image size limits, or the stricter per-image limit that takes effect once a request holds more than 20 images. Resize both kinds before returning them.

Shrinking screenshots adds a second duty: scale Claude's coordinates back up by the inverse of your factor before dispatching them. In Python:

```python
SCALE = 0.5  # factor applied to screenshots before returning them

def to_browser_pixels(target):
    return round(target["x"] / SCALE), round(target["y"] / SCALE)
```

Keep the returned screenshots one consistent size, because the viewport size is inferred from them.